**We want to trial Claude Tag with two teams first. Is it all of Slack or nothing?**

It isn't all or nothing. Admins can restrict where Claude Tag, the admin-provisioned version of the `@Claude` Slack app, operates by limiting Claude to specific channels, and a pilot is a typical reason to do so.

Plan for this when you pair, because pairing defaults every workspace and channel to the **New** version, which is Claude Tag. Leaving the other channels on the earlier Claude in Slack isn't a way to stage the rollout. That version is retired, a workspace or channel can't be switched to **Legacy (disabled)**, and one still on Legacy gets a notice or no reply in channels.